Sam, a consultant migrating a library's catalogue site, has written a 6,500-character description of what "finished" means and wants his assistant to work toward it. In Claude Code 2.1.354 that fits, because `/goal` takes up to 8,000 characters, up from 4,000. The release also made Claude stop sooner once the goal is met. If Sam adds a limit such as "or stop after 20 turns" and only that limit ended the goal, Claude Code says so.

Sam suspects, too, that an old instruction is hurting the summaries he gets. Version 2.1.354 improved `/doctor prompt-audit` to check saved memories and to find writing-style rules, such as "sacrifice grammar", that the changelog says make Claude's writing worse.